**Q: What happens if a Managed Agents agent overwrites a good memory with junk? Is the earlier content lost?**

The earlier state can be recovered. In Claude Managed Agents, a memory store (beta) holds text documents called memories, and each change to a memory produces a memory version. Versions are immutable, so a later write can't alter one that was already recorded.

This gives you two things for everything the agent writes. One is an audit trail showing how a memory changed. The other is point-in-time recovery, which covers your case: you can get back to the content as it stood before the bad write.